**Which credential should create EFS user profiles? I only have the `ant` admin login I used to save our buckets.**

Switch away from it. During storage setup for Enterprise Frontier Safeguards (EFS, beta) on Claude Models on Google Cloud (Google managed), you ran `ant auth login --profile admin --admin` and exported a short-lived token so that you could call the Admin API. Onboarding end customers uses a different sign-in.

Before the first end customer, clear the token:

```bash
unset ANTHROPIC_AUTH_TOKEN
```

Then leave the `ant` CLI's admin profile. After that, you have two options: sign in with the CLI to your default workspace, or use another credential for onboarding calls.